**The append command for the `mnt` mapping, piece by piece**

```bash
printf 'mnt\tSystem/Volumes/Data/mnt\n' | sudo tee -a /etc/synthetic.conf
```

This adds the macOS mapping needed for Claude Managed Agents memory stores on a self-hosted worker (beta). The first column is the name `mnt`, and the second is the directory that holds `memory`. Between them, `\t` writes the tab that the file requires. The command prints the line it adds. Each execution appends a further line, so use it exactly once.